The elasticsearch-cluster-health skill in the Elastic plugin for Claude diagnoses an Elasticsearch cluster whose status is not green. Its output is the single most likely cause of the problem, together with remediation. The skill is meant to be used when an operator reports yellow or red status, unassigned shards or allocation failures.